Which place must the value stay out of: plan output, or state as well? With the beta Anthropic Terraform provider, the answer points to one of two mechanisms. If the goal is to hide it from plan output, marking it as sensitive does that, but Terraform still writes it to state. Exclusion from both state and plans comes only with a write-only argument, the kind used for vault credential secrets and for a deployment's GitHub repository token.